**Building a zip of our marketplace folder in a script for `validate_archive`. Any rules on compression, size or layout? Can I add a label field to the form?**

No extra fields. The Plugins API's `validate_archive` endpoint (Claude Enterprise only) takes `multipart/form-data` with exactly one part, named `archive`, sent as a file part that has a file name. Any other form field is refused.

The file must be a `.zip` of the marketplace directory, 32 MB at most, compressed with DEFLATE or STORE only. Its contents can sit at the root of the archive or inside one wrapping folder, the layout a Git host's download produces. With the Python SDK, open the file in binary mode:

```python
import anthropic

client = anthropic.Anthropic()

with open("marketplace.zip", "rb") as archive:
    report = client.organization.plugin_marketplaces.validate_archive(archive=archive)

print(report.total_plugin_count)
```